**Q: New to this. My Python MCP client can't fetch resources yet. What do I have to add, and do I need any extra imports?**

You need to implement a `read_resource` function. In the Model Context Protocol (MCP), resources are pieces of information a server exposes so they can be included directly in prompts, and this function is what gives your Python client access to them. It makes a request to the MCP server, then processes the response based on its MIME type, the label that tells the client how to parse the content.

Add these two imports first:

```python
import json
from pydantic import AnyUrl
```

The `json` module parses resources whose MIME type is `application/json`, and pydantic's `AnyUrl` type wraps the resource's URI string when you make the request.